**Ending Claude's GitHub access under the GitHub CLI sign-in**

To stop a running local GitHub connector from reaching GitHub after logging out of GitHub CLI, a user either clicks **Disconnect** or quits Claude Desktop. Until one of those happens, the built-in connector retains the access it already has. The rule covers Claude Desktop 20.10192.0 or later on third-party inference, where an entry without `clientId` takes its token from GitHub CLI. Logging out with `gh auth logout` is not enough by itself.